**Handover memo: inheriting the operation of an MCP tunnel**

Tomasz, from Monday your team runs our MCP tunnel on Claude Platform, the link through which Anthropic's side reaches the MCP servers near our Kubernetes cluster. The feature is still a research preview that requires an access request. We installed it with Anthropic's Helm chart and programmatic access, so the chart's setup component authenticates through Workload Identity Federation and keeps the credentials in a Secret.

Anthropic publishes two pieces of guidance that you should read this week.

*Security.* It has three subjects: hardening the deployment, rotating credentials, and responding to a breach.

*Troubleshooting.* It helps you diagnose a misbehaving tunnel, whether the issue lies in routing, in TLS or in connectivity.

The rotation you will run yourself is the tunnel token. Increment `tunnel.tokenVersion` in `values.yaml`, then force setup, which re-runs on an upgrade only when forced:

```bash
helm upgrade mcp-tunnel \
  oci://us-docker.pkg.dev/anthropic-public-registry/charts/mcp-tunnel \
  --version 2.1.0 \
  -n mcp-tunnel \
  -f values.yaml \
  --set setup.force=true
```

Keep `--version` on every upgrade so that a newer chart is not pulled unexpectedly.

Certificate renewal is automatic in our mode. A daily CronJob signs a fresh server certificate once expiry is within `serverCert.renewBefore` (30 days by default), and the proxy hot-reloads it without a restart. Monitoring expiry and confirming that renewal completes remain our responsibility.

One hardening option to consider: ingress to the proxy pod is denied by default, while restricting egress requires `networkPolicy.egress.enabled: true` and a populated `networkPolicy.egress.mcpServers`.